**`web_fetch` and `web_search` in `agent_toolset_20260401`**

`web_fetch` and `web_search` are entries in the `configs` array of `agent_toolset_20260401`, the agent toolset for Managed Agents (beta) on the Claude API. Each has an `enabled` setting. With the `ant` CLI, enabling both gives a research agent access to the web:

```sh
ant beta:agents create \
  --name "Research Agent" \
  --model '{id: claude-opus-5-6}' \
  --tool '{type: agent_toolset_20260401, default_config: {permission_policy: {type: auto}}, configs: [{name: web_fetch, enabled: true}, {name: web_search, enabled: true}]}'
```

For an agent whose work doesn't involve the web, set both entries to `enabled: false`.